**Why only the MCP requests in a batch came back `errored`**

Picture a Message Batches API job in which some requests connect to a remote Model Context Protocol (MCP) server, and exactly those requests finish with an `errored` result. Batching itself isn't the obstacle. Batches support the beta MCP connector, and their MCP tool calls follow the pricing used for ordinary Messages API requests. The pattern fits an organization whose admin switched off **Allow access to the MCP connector**, which yields that result for each request carrying the `mcp_servers` parameter.